**Q: Is a plain `let` at the top of my Claude Code mod's file okay for remembering things? My pane keeps jumping back to its first tab whenever I save the file.**

That's expected. A module-level variable survives only until the module reloads, and editing the module during development is one thing that causes a reload. The new instance begins from the variable's initial value, hence the jump to the first tab.

Such variables fit values you can lose without harm, and the active tab of a pane is a typical case. For anything that must outlast a reload, use `$.state`, which lasts until the session ends or the user runs `/clear`, `/resume`, or `/branch`, or use `$.store` for values that carry across sessions.